A home-repair quoting agent calls a pricing tool in a loop. To tidy the history, its developer wrote a helper that keeps only text and tool calls from each model reply and throws away anything that looks blank. That helper has to go before the agent moves from Claude Opus 5 to Claude Fable 5.2.

Claude Fable 5.2 always runs with adaptive thinking, and its Messages API responses can include `thinking` content blocks. The rule for these blocks is to pass them back unchanged on every turn. Empty ones count too, so a filter on blank content breaks the rule.

Inside the tool-use loop, the agent sends the `thinking` blocks back along with the tool results. In practice, the developer removes the filter and keeps each block as the API returned it.